**I'm writing error handling for Claude's tool search, and I wondered what happens when the search finds nothing at all. Which error code should I catch?**

There is no error code to catch, because the Claude API treats zero matches as a normal search result. The tool search tool, which lets Claude find deferred tools on demand, returns its usual `tool_search_tool_search_result` object with an empty `tool_references` array:

```json
{
  "type": "tool_search_tool_result",
  "tool_use_id": "srvtoolu_01ABC123",
  "content": {
    "type": "tool_search_tool_search_result",
    "tool_references": []
  }
}
```

To log searches that came back empty, check the length of `tool_references`. A search that actually failed looks different: its `content` has type `tool_search_tool_result_error`. Keep the empty result block in the message history as is, like any other search result.